Scientists tend to stay in a safe local space, work laterally and postpone the experiment that frightens them. Such avoidance is human nature, but it is also a critical failure mode, according to Risk Assessment and Assumption Analysis, Skill 2 of the scientific-problem-selection skill in Anthropic's bio-research plugin. The last of its eight key principles tells researchers to look for this behavior in themselves and calls it the "Ostrich Pattern."